**Q: I assume the session-report skill only covers the past week of Claude Code usage. Am I stuck with seven days?**

No. Seven days is only the default. Anthropic's session-report skill, from the `anthropics/claude-plugins-official` repository, normally runs its bundled analyzer with `--since 7d`:

```sh
node <skill-dir>/analyze-sessions.mjs --json --since 7d > /tmp/session-report.json
```

In that command, `<skill-dir>` is the directory containing the skill's `SKILL.md`. The skill tells Claude to honor a different range when the user passes one, such as `24h`, `30d` or `all`. For an all-time report, the `--since` option is omitted from the command altogether.